**When a subagent's tools differ from its definition**

A Claude Code subagent can end up with a tool set that doesn't match its definition in two ways. A tool named in `tools` may be missing, since anything unavailable to subagents is never granted. One tool may also be present despite being left out of `tools` or placed in `disallowedTools`. In auto mode on Claude Code v2.1.271 or later, most non-fork subagents receive the tool that delivers their final report, `SubagentHandback`.